The `organization_id` query parameter of List Plugin Installation Settings, `GET /v1/organizations/plugins/{plugin_id}/installation_settings` in the Claude Enterprise Plugins API, selects the organization to read and can produce two error codes. A value that is neither a UUID nor an `org_`-prefixed ID returns a 400. A 404 is returned when the organization is not a child of the key's parent, when the Plugins API is not available in that organization, or when a key limited to its own organization passes another organization's ID.